The `ClosedCaptionControllerEventListener` class, an example in the Windows captions guide of the partner-built Zoom plugin for Claude, has a constructor with two optional callbacks, `onTranscription` and `onCaption`. Both have the type `std::function<void(const std::wstring&, unsigned int)>` and default to `nullptr`. The class also declares a private helper, `wstringToUtf8`, which converts a wide string to a `std::string`.

```cpp
using TranscriptionCallback = std::function<void(const std::wstring&, unsigned int)>;
using CaptionCallback = std::function<void(const std::wstring&, unsigned int)>;

ClosedCaptionControllerEventListener(
    TranscriptionCallback onTranscription = nullptr,
    CaptionCallback onCaption = nullptr
);
```